For a four-month harvest season, an orchard cooperative will let Claude query its irrigation-sensor MCP server. The developer would like one server certificate to last the whole season, and wonders how long the generated one is good for.

The default is 90 days. MCP tunnels on Claude Platform, currently in research preview, set the validity period of the tunnel proxy's server certificate with `--cert-duration`, which defaults to `2160h`. The flag exists on both setup subcommands: `setup init`, which generates the CA and server certificate when attaching to or creating a tunnel, and `setup renew-cert`, which issues a replacement server certificate signed by the stored CA.

To cover 120 days, the developer passes the equivalent number of hours:

```bash
docker compose run --rm setup renew-cert \
  --output dir:/path \
  --cert-duration 2880h
```

Any run that omits the flag produces a certificate valid for `2160h`.